Read the `sub` claim of a token that SPIRE issued through the Workload API and you find a URI made of a trust domain and a path, in the form `spiffe://<trust-domain>/<path>`. The token is a regular signed JSON Web Token, known as a JWT-SVID, and it is what a workload presents to Anthropic when federating with the Claude API. The URI is the workload's stable identity, called its SPIFFE ID.